**Two things: can I test my Claude Code scheduled task without waiting until tonight, and can I stop it over the holidays without rebuilding it later?**

Yes to both, from the detail page of the cloud scheduled task (research preview), which you open by clicking the task at claude.ai/code/routines.

Click **Run now** to start a run immediately, without waiting for the next scheduled time.

For the break, use the on/off switch at the top of the page, which pauses or resumes the schedule. A paused task keeps its configuration, so there is nothing to recreate, but it doesn't run until you turn it back on yourself with the same switch.